Seven disclosures land on an IP manager's desk at a garden-tool manufacturer in one week. She needs to know which cannot wait, and she has heard that one of the designs was already shown to buyers.

Screen 4 of `/ip-legal:invention-intake`, a first-pass screening skill in the ip-legal plugin of Anthropic's claude-for-legal repository, is aimed at this. Titled "Public disclosure / bar dates", it asks whether the invention has been disclosed, sold, offered for sale or publicly used. The skill calls it the most time-sensitive screen, because the answer can kill patentability absolutely or start a clock that cannot be stopped. Each invention is sorted into 🔴 likely barred, 🟡 clock is running, or ✓ clear. If the screen finds a within-one-year US disclosure, or any public disclosure with foreign rights in scope, the output is flagged **time-sensitive** at the top.